An agency reporting on its entire book of clients, or an in-house team working with more than one account or marketplace, needs reporting that spans them. Multi-account and multi-marketplace reports, client reports across the whole book, and moving between brands and accounts within a conversation are features aimed at those two audiences. They come from Adspirer Marketing Analytics & Attribution, a read-only marketing analytics plugin in the Claude marketplace.